**Q: After turning on verbose mode in Claude Code, I see a token number to the right of my status line. Isn't that just the spinner's count repeated?**

No, the two numbers measure different things. Enabling verbose mode adds a token counter to the notification area, which outside fullscreen rendering is the right side of the status line row. That counter shows the size of your context as the last API response reported it. The number beside the spinner is a per-turn count, so the two aren't the same figure. Verbose mode adds the counter, not your status line script, and it shares that area with system notifications like auto-updates.